ZDR (zero data retention) eligibility for Claude Managed Agents is a "no" with a single carve-out. The feature, in beta on the Claude API and Claude Platform on AWS, is not eligible, except for self-hosted Managed Agents under Legacy ZDR. Self-hosting alone does not meet the exception, because it names both conditions together. Each session is a stateful resource, and its transcript stays in place until you delete it.